Gaps in an answer can have two causes: the document omits something needed, or Claude is unsure about a point. A prompt can prepare for both. This example asks Claude to assess a merger and acquisition report:

```text
As our M&A advisor, analyze this report on the potential acquisition of AcmeCo by ExampleCorp.

<report>
{{REPORT}}
</report>

Focus on financial projections, integration risks, and regulatory hurdles. If you're unsure about any aspect or if the report lacks necessary information, say "I don't have enough information to confidently assess this."
```

The final sentence is the uncertainty instruction, a way of allowing Claude to say "I don't know" that reduces hallucinated content.